**Q: Honestly confused by the agent fields in Claude Managed Agents. There's `tools` and there's `mcp_servers`, and MCP seems to show up in both. What's the difference?**

They are two separate top-level arrays on the agent object, and each covers a different part of the setup.

`mcp_servers` holds MCP server connections, meaning the servers themselves.

`tools` holds the tool entries, which come in three kinds: the agent toolset, the MCP toolset and custom tools.

That explains the overlap you noticed. The connection to an MCP server is listed in `mcp_servers`, while the MCP toolset is an entry in `tools`, next to any agent toolset or custom tools. Neither array is required when you create an agent, since only `name` and `model` are mandatory. An agent that doesn't use MCP can omit `mcp_servers`.